**Channel memory and routines in Claude Tag**

Channel memory is what Claude Tag, Claude working in a team's Slack channels, remembers for a channel, and a routine is standing work that it runs on its own, such as a Monday-morning report. Neither is created on a settings page. People shape both by talking to Claude Tag in the channel. An Owner can review them afterward: memory files open from the ⋯ menu on a workspace's or channel's page, and routines are listed on the Activity page's Scheduled work tab.